**A pairing session: planning before editing for Claude Opus 5.6**

Mara had inherited three codebases and a request to put them on Claude Opus 5.6. Her colleague Dev suggested letting Claude survey the first one through the `/claude-api` command without touching any files:

```text
/claude-api list what breaks moving to claude-opus-5-6. Don’t edit code.
```

That project called the Messages API with Claude Opus 5.5. Dev explained that this is a gentle starting point: Claude Opus 5.6 is priced the same as Opus 5.5, and the existing settings for thinking and tool choice continue to work. Mara asked what was left to worry about. He named two checks that come first. One is the model's data retention requirement. The other is whether the code edits earlier turns, because a request that sends thinking blocks back must keep those turns unchanged. With both settled, she ran the command that performs the migration:

```text
/claude-api migrate this project to claude-opus-5-6
```

The second codebase used an Opus model that predates Claude Opus 4.1, and Mara could not find it among the starting models. Dev told her to select Claude Opus 4.1 and follow its changes and checklist. Had it been a Sonnet model from before Claude Sonnet 5, he added, the Claude Sonnet migration guide would come first.

The third turned out to be an agent on Claude Managed Agents. They set it aside, since the Claude Opus 5.6 migration guide addresses Messages API code (from Opus 5.5, earlier Opus models, or Sonnet 5 or later), and Managed Agents users follow their own steps for moving an agent to a new model.